**Q: I've been told that before enterprise-managed authorization, once an admin switched on an MCP connector in Claude, everybody could just use it. Is that how it worked?**

No, there was a second step. Before Anthropic introduced enterprise-managed authorization in June 2026, turning on a Model Context Protocol (MCP) connector in Claude took action at two points. First an admin enabled the connector for the organization, and then every individual user had to authorize it themselves. The admin's switch alone did not connect anyone. Enterprise-managed authorization streamlines that second, per-user step by having the organization configure authorization centrally through its identity provider.